With the Intuit QuickBooks Plugin for Claude, day-to-day bookkeeping begins when the user connects their bank and card accounts. Transactions can then be categorized and matched as they arrive, and each account can be reconciled to its statement. The plugin also lets the user keep four sets of records current: the chart of accounts, products, customers and vendors.